**Product wants a little "checking inventory…" line between tool calls, with none of the model's reasoning visible. Which Claude feature fits?**

Progress updates. That's the Claude feature to use when users should see a status line between tool calls and no reasoning on screen.

The feature that's easy to confuse with it is interleaved thinking, which is Claude reasoning about a tool result before its next call or its answer. On a model like Claude Opus 5.6, those thinking blocks hold reasoning, which is what your product team wants hidden. They also make an uneven status feed, because interleaved thinking is part of adaptive thinking and Claude determines which results need more thought. Some results may get none.